# Decision Guide: Claude.ai or Claude Code for a Coding Task

Developers who already use Claude.ai often ask what Claude Code adds. Three questions help settle which one suits a piece of work.

**Does the task need access to your project?** Claude Code has direct access to your files, your terminal and your entire codebase, and Claude.ai does not. Getting coding help from Claude.ai means copying code into the conversation and pasting results back into your project. With Claude Code that round trip disappears, because it goes in and does the work itself.

**How many files will change?** Suppose you want to refactor a function that many parts of the project call. Carrying every affected file back and forth by hand is slow. Claude Code can edit files across a whole project, so it can refactor the function and also update each file that references it.

**Do you want actions carried out for you?** The central distinction between the two products is that Claude Code works as an AI agent, meaning software that interacts with its environment and performs actions to complete a defined goal. Choose Claude Code when you want to state the goal and have the changes made in your project.

Once you have settled on Claude Code, pick where to run it:

| Where you like to work | Where Claude Code is available |
|---|---|
| A command line | The terminal |
| A code editor or IDE | Visual Studio Code and JetBrains IDEs |
| A desktop application | The Claude Desktop app |
| A browser | The web |